**Pinning a minimum SDK version for non-beta Admin API calls**

*I'm setting dependency floors for our Ruby and PHP tooling. Which releases moved the Claude Admin API calls out of beta, and is the old path gone?*

Use Ruby SDK 1.75.0 and PHP SDK 0.53.0. In the releases of September 30, 2026, the out-of-beta Admin API methods were called under `client.organization`. The matching versions elsewhere were Python SDK 1.10.0, TypeScript SDK 0.130.0, C# SDK 12.52.0, Go SDK 1.77.0, and Java SDK 2.67.0. In version 1.37.0 of the `ant` CLI, the equivalent was `ant organization`.

The old paths were not removed in those releases. They kept `client.beta.organization` in the SDKs and `ant beta:organization` in the CLI.